**Q: My prompt text is identical between two Claude API calls, yet the second one rewrote the cache. All I touched was `speed`. Is that a bug?**

No, that is expected. Request-level settings take part in cache invalidation along with the prompt text. Each of these changes invalidates Claude's prompt cache:

- a different `effort` value
- a different thinking configuration
- a different `speed` setting
- an edit to the system prompt
- an edit to a tool definition

Structured outputs belong on your list as well: switching the output format invalidates the cache for that conversation. When effort must change mid-conversation, per-message effort (in beta) keeps the cache on models that support it.